Access Transparency has two triggers on Claude Platform on AWS, and both act on a single workspace. One is turning on Enterprise Frontier Safeguards (EFS), which lets you bring your own storage and do your own review. The other is attaching a customer-managed key to the workspace. After either action, the feature turns on automatically and gives you an `anthropic_access` event when someone at Anthropic views data that it covers. Once on, it can't be turned off.